**Q: We've run this part for years and the customer just sent a drawing for a new revision. I figure Claude for Manufacturing treats it as an adaptation of the old part and starts pricing from our old routing?**

No. The `customer-inquiry-intake` skill classes a new revision of a part the plant has run before as geometry path `C2`, the path for a package that holds a drawing. The drawing is the geometry. The earlier revision's routing and actuals are history for the `quote-build` skill, not a model to adapt, and Claude is told not to present the old routing as where pricing starts, because a routing for another revision is superseded.

Classifying a path is only reading the package. It never builds anything, and a line is never relabelled to a path it is not.